Finance at a ski-resort booking company wants to consolidate vendors and asks engineering which route to Claude would still let the snow-report agent run its scripts on the resort's own servers.

The capability at stake is self-hosted sandboxes in Claude Managed Agents, where your own worker process executes the agent's tool calls. It is offered through the Managed Agents API on three platforms, in beta and for all models on each:

- **Claude API:** prebuilt workers ship with the `ant` CLI and the Python, TypeScript and Go SDKs.
- **Claude Platform on AWS:** the worker authenticates with AWS IAM (SigV4) or an API key generated in the AWS Console.
- **Claude Models on Google Cloud (Anthropic managed):** you write your own worker, which calls the Environments Work endpoints.

Any of the three keeps the scripts in-house. Engineering should budget time for building a worker if finance picks Google Cloud.